`type-design-analyzer` reviews type design quality and invariants as part of Anthropic's PR Review Toolkit plugin. It rates four dimensions, each on a 1-10 scale: type encapsulation, invariant expression, type usefulness and invariant enforcement. The plugin's README lists three occasions for it: when introducing new types, during pull request creation with data models, and when refactoring type designs. A request such as "Review the UserAccount type design" is given as a trigger.